Conversation titles and memory are examples of background processing that Claude performs for an organization. That work runs on United States servers, along with usage in Claude Code, Claude Desktop and the rest of the Claude apps, when a usage-based Claude Enterprise organization has switched on US-only inference. This one setting therefore governs where model processing happens both for the responses members request and for the background tasks around them.